**Q: I'm declaring `computer_toolset_20260801` and was about to add a `name` plus my screen width and height. What are those fields called?**

Leave them out. The computer use toolset entry, which lets Claude operate a desktop through screenshots and mouse and keyboard actions, takes no `name` and no display dimensions. The declaration in a Claude API request is only the type:

```json
{
  "tools": [{ "type": "computer_toolset_20260801" }]
}
```

Coordinates are expressed in the pixel space of the screenshots that your application returns, so a click position refers to pixels in the image you sent back. If there are actions you don't want available, turn them off individually through the entry's `configs` field.